**Planning question: is fixing preserved-thinking breaks a one-time cleanup or a permanent tax?**

That depends on the cause. On Claude API models with preserved thinking, such as Claude Mythos 5.2 or Claude Haiku 5.5, editing earlier conversation content invalidates the `thinking` blocks after the edit. The migration workflow sorts causes into five severity tiers: 0 (fine, not an edit), 1 (accidental), 2 (fixable), 3 (recurring) and 4 (stop). Tiers 0 through 2 are one-off: apply the fix once and the harness stops breaking. Tiers 3 and 4 keep costing, because they recur on every conversation that reaches them. Measure those two before deciding what to do, and assign every cause a tier before you plan the work.